**Q: I'm a bit nervous about an API key for Claude floating around forever if it ever leaks. Is there any way to make one stop working on its own?**

Yes. The Claude Console lets you give a key an end date at the moment you create it. This works for regular API keys and for Admin API keys, and the feature is offered for API accounts. The purpose is damage control: if a key leaks, an expiration date limits how much harm the leak can do. You set the expiration during key creation in the Claude Console, where you pick a preset length, enter a custom duration, or choose Never.